Connectors, skills and plugins appeared in one combined list in third-party (3P) deployments of Claude Desktop beginning on 2026-12-08. Someone searching for a skill or a connector on v18.57950.1 would find it beside the plugins, despite the page's narrower name. The place to open was the Plugins page in Customize.